**Troubleshooting: a self-hosted sandbox can't reach a private MCP server**

*Applies to Claude Managed Agents (beta) on the Claude API.*

**Symptom.** An agent runs in a self-hosted sandbox, meaning that its workspace is on your infrastructure. Its bash commands reach internal hosts without trouble, yet a private MCP server in front of the company wiki is unreachable.

**Cause.** Self-hosting moves only some of the agent's activity into your network. Claude stays on Anthropic's side and determines the next tool call. Your worker, the program that you run, performs the bash and file calls, sends back each result, and can serve custom tools. Those three kinds of tool run inside your network. MCP connections are different: Anthropic opens them, not the worker, so the worker's position in your network doesn't make a private server reachable.

**Fix.** Use an MCP tunnel to reach the private server. A tunnel works with a self-hosted sandbox and equally with an Anthropic-managed cloud environment. MCP tunnels are in research preview, require an access request, and are available only on the Claude API.

**A related surprise.** The web search and web fetch tools don't execute on your worker either. Both run on Anthropic's side, outside the sandbox, even when you host the sandbox yourself.

| Activity | Where it happens with a self-hosted sandbox |
| --- | --- |
| Bash and file tools | Your worker |
| Custom tools served by the worker | Your worker |
| Connection to MCP servers | Made by Anthropic |
| Web search and web fetch | Anthropic's side |
| Choosing the next tool | Claude, on Anthropic's side |